A pricing analyst at a mobile operator asks a practical question: if an assistant proposes a price change, will it say how many customers are affected before anything goes live? The merchant portal in the telecom example of Anthropic's anthropics/commerce-agents repository, which models a demo carrier called ACME Mobile, demonstrates that workflow.

The portal reads churn and shows the subscriber base per plan. Plan price moves are staged first, and a staged move states how many lines it touches. The move is then applied from its preview card. To see the churn side, the analyst can open the portal and try the README's first portal prompt: "Show me churn by plan across the base. Which plan is bleeding, and since when?" The portal starts with this command:

```bash
python scripts/run_demo.py telecom --merchant
```